`create_stream(params)` takes the place of `create()` for large output limits in the Claude API Rust SDK. A setting such as `max_tokens(64000)` is above 21,333, the point past which `create()` fails before sending under the default timeout. Streaming does not mean giving up the whole reply: `accumulate()` builds the message and `final_message()` returns it.

```rust
let params = params.max_tokens(64000);
let mut stream = client.messages().create_stream(params).accumulate().await?;
let message = stream.final_message().await?;
```